# Design note: choosing an access token lifetime for Enterprise Managed Auth

**Context.** Our MCP connector supports Enterprise Managed Auth (auto-connect), available on Claude Team and Enterprise plans. Claude sends our authorization server an identity assertion, a signed JWT, through the grant `urn:ietf:params:oauth:grant-type:jwt-bearer`. After validating the assertion and finding the user, we return a standard OAuth token response. This note fixes what that response contains.

**Decision.** For the JWT bearer grant, we include `expires_in`, set the access token lifetime to one hour, and issue no refresh token. The interactive OAuth flow keeps its refresh tokens, because it relies on them.

**Why a short lifetime costs users nothing.** Claude handles expiry by exchanging a new assertion, and no user interaction is involved. An hour-long token doesn't send anyone to a sign-in or consent screen when it runs out.

**Why the lifetime matters for offboarding.** An assertion is issued either by the customer's identity provider or by Claude. For the Claude-issued kind, removing a user from the customer's Claude organization makes Claude stop signing assertions for that person, so no new token can be obtained that way. Removal doesn't cancel tokens we have already handed out; they remain valid. The lifetime is therefore the upper bound on how long a removed user keeps access.

**Illustration.** A token is issued at 09:00 and the user is removed from the Claude organization at 09:10. With a one-hour lifetime, the token works until 10:00, and Claude signs no new assertion to replace it. With a 24-hour lifetime, the same token would work until 09:00 the following day.